An office manager's Monday holds three chores: polish an announcement, fill empty columns in a vendor database, and find out how expenses get approved. Notion has a Claude-powered feature for each, according to Anthropic's Notion case study. AI Writer helps users create and refine content, which suits the announcement. Autofill populates database fields automatically. Enterprise Search lets users ask questions about anything in their workspace and draws answers from their entire knowledge base and connected apps. Finding information is not confined to search, either. Notion co-founder Simon Last said the company integrated its retrieval system throughout the platform, "including in our writing assistance." He explained that this lets users instantly access relevant information from the whole workspace, whether they are drafting a document or asking a specific question.